**Stopped reading after the last `thinking_delta`. Am I missing anything?**

*Q: Multi-turn chat on the Claude API, streaming with `display` set to `"summarized"`. I save the summary text and the answer text, then send both back on the next turn. Good enough?*

A: You are missing the signature. A thinking block has a signature as well as its summary text, and when the block is streamed the signature comes last, after the summary. Code that only joins the `delta.thinking` pieces doesn't capture it. To continue the conversation, build the final message with your SDK's helper, which keeps the signature, and use that message for the next turn. Printing `thinking_delta` and `text_delta` content as it arrives is still fine for display.